# Questions and answers: managing local scheduled tasks in Claude Code Desktop

**Where do I go to manage a task I already created?**
Open its detail page. In the **Code** tab, click **Scheduled** in the sidebar and pick the task from the list. If your app uses the earlier name, the sidebar says **Routines**. The detail page is where you run the task now, pause or resume it, edit it, look over its history and allowed permissions, or delete it.

**I asked Claude for a single run last Monday. Why can't I find that task?**
Claude can set a one-time local task for a future time when you ask in a local Desktop session. If such a task has already run and isn't on the **Scheduled tasks** page, use the sort icon above the list and choose **Include completed**.

**How do I learn why a run was skipped?**
Hold the pointer over the skipped entry in the task's history. The explanation will be that other scheduled tasks were already running, that the task's previous run was still in progress, or that your computer was asleep. Local tasks run on your machine and need the app open and the computer awake.

**Can a task adjust its own schedule or prompt?**
Yes, through the MCP (Model Context Protocol) tool `update_scheduled_task`. You need to be involved on every occasion: click **Run now**, then approve the call.